A freelance Python developer is deciding what to install for a client project and does not want to pull in libraries she will never use. She is working with `commerce-common`, the package in Anthropic's anthropics/commerce-agents repository that holds the mechanisms shared by the shopping agent and the merchant agent.

The package splits its optional pieces into three extras. `[sdk]` installs the optional dependencies of `agent_sdk.py`, the SDK runtimes' shared plumbing, which needs `claude-agent-sdk`. `[mcp]` installs those of `mcp_server.py`, the MCP servers' shared plumbing, which needs `mcp`. `[examples]` adds what the example hosts import.

Test tooling is handled separately: `requirements-dev.txt` pins the test tools.

Her client runs MCP servers and has no SDK runtime, so `[mcp]` is the extra she needs, with `requirements-dev.txt` for the test tools.